Before adding twelve specialties to a city government's resident help desk, the lead developer wants a number: how much context does each one take up on a request where it isn't used at all?

If the specialties are Agent Skills, the answer is about 100 tokens per Skill. That is the cost of Level 1 metadata, the `name` and `description` in the YAML frontmatter of the Skill's `SKILL.md` file:

```yaml
---
name: pothole-reports
description: Turn resident messages into road repair tickets. Use when a resident reports potholes or damaged pavement.
---
```

This metadata is always loaded at startup and included in the system prompt, whether or not the Skill ends up being used. Twelve Skills come to roughly 1,200 tokens. Until a Skill is triggered, those two fields are the only part of it in context, on `claude-sonnet-5` or any other supported model.